**`tools.agent_toolset_20260401.default_config.enabled`**

In the Anthropic Terraform provider's `anthropic_beta_bedrock_agent` resource (a Managed Agents agent on Amazon Bedrock), this optional Boolean sets whether tools are enabled and available to Claude by default. It defaults to true if not specified. Removing it from the configuration keeps the current value, but editing or moving the list entry can reset it. Inside the resource it is written like this:

```terraform
tools = [{
  agent_toolset_20260401 = {
    default_config = { enabled = true }
  }
}]
```